**Which call the browser terms describe**

An auto-parts app makes two kinds of calls to Claude Sonnet 5.6. One rewrites product descriptions with no tools. The other has Claude click through manufacturers' sites to confirm that a part fits a given car. Reviewing the code, a new teammate asks which call the browsing data terms are about.

The second call uses the browser use tool, where Claude acts on webpages in a browser the app runs. That tool's data handling terms apply to `/v1/messages` requests that use the `browser` toolset, so the sign to look for is this entry in the request:

```json
"tools": [{"type": "browser_toolset_20260801"}]
```

For such requests, the tool is eligible for zero data retention (ZDR), with restrictions for Covered Models. It is not HIPAA eligible, although requests that include it are not blocked.